**Q: We built a defensive security tool on Claude. Customers use it themselves, but they can't steer the model and never see what it outputs directly. Can that get CVP approval, and can we keep data retention off?**

It can be approved, but not with data retention off. In Anthropic's Cyber Verification Program (CVP), what you describe is a constrained product: something you built that customers use for defensive security work, without being able to direct the model or see its raw output.

Applications for constrained products are accepted for Defense Access, the tier for work such as security operations, incident response, and malware analysis. Data retention is required to be on. Your organization must already be approved for a CVP tier before you apply for the product in the Verification Portal.